The `/v1/agents` endpoint of Claude Managed Agents (beta) lists agents when it receives a `GET`. A `POST` to the same URL creates an agent instead. The list request has no body and uses the common Managed Agents headers: `Content-Type: application/json`, `x-api-key`, `anthropic-version: 2026-10-21` and `anthropic-beta: managed-agents-2026-04-01`.

```bash
curl https://api.anthropic.com/v1/agents \
  -H "Content-Type: application/json" \
  -H "x-api-key: $ANTHROPIC_API_KEY" \
  -H "anthropic-version: 2026-10-21" \
  -H "anthropic-beta: managed-agents-2026-04-01"
```